**One exchange, three representations**

A prompt sent to a workspace under Enterprise Frontier Safeguards (EFS), a beta feature, can leave traces in three categories of data. The categories are easiest to tell apart by asking what happens to the words of the prompt and the response.

In **Sealed Safety Data**, the words are present but encrypted. This category holds prompts, responses, and the model's reasoning in Anthropic's own encrypted format, and its purpose is automated safety monitoring. Owning the bucket gives the customer no view into it: the customer's team can't read Sealed Safety Data even in storage the customer controls.

In a **Transcript**, the words are present and legible. Anthropic writes Transcripts in a form the customer's team can read, while Anthropic's identities can't read the Transcripts in the customer's bucket. Transcripts might cover requests that never result in a Safety Case, so the set can be wider than the cases under review. Customers should therefore plan who has read access to the bucket.

In **Safety Correspondence**, the words are absent. This category consists of Safety Cases, Safety Notices, and the customer's Safety Case Responses, and none of them ever contains prompts or responses. A Safety Case instead carries identifiers and details such as its status, timestamps, policy categories, and any enforcement action taken, along with references to the related Transcripts.

These references connect the second and third categories. A reviewer who opens a Safety Case learns which policy category applies and what action was taken. To read what was asked and answered, the reviewer follows the reference to the Transcript, because the case omits the text and the sealed copy can't be opened.